**Timeline of INC-2006, a fictional CI incident in Anthropic's On-Call Kit**

The `anthropics/oncall-kit` repository on GitHub is a reference implementation for putting Claude in a team's incident channel. It is not maintained and does not accept contributions. Among its files is `test-fixtures/corpus/threads/INC-2006.md`, a sample incident thread dated 2026-06-02 and headed "FICTIONAL — test fixture". The events below did not happen at a real team. They show one responder, Mel Ortiz, working a continuous integration (CI) alert from start to finish.

1. **Alert, 16:52.** The alerts-bot reports that `ci-failure-rate` is firing and points to #ci-alerts. Mel Ortiz takes the incident.
2. **Scope.** Mel compares the failure rate by pipeline over 6 hours with the previous day, using this query:

```
sum(ci.test.failures) by (pipeline)
```

3. **Timeline check.** Mel looks at the releases feed and at merges to `ci/` paths in the last 2 hours.
4. **One full log.** A complete failure log is pulled from the log store and read in full, "not just the summary."
5. **Root cause.** Mel names a hermeticity bug, meaning that a test's result depended on something outside its own controlled inputs. In this case the test read the wall-clock time, and it passed on a local machine while failing in CI.
6. **Fix.** The problem is routed to the owner of the test.
7. **Resolution, +30m.** Metrics are back to baseline, and Mel resolves the incident.

Evidence comes first in this order: three steps of gathering data precede the diagnosis, and the incident is closed once the metrics have recovered.